**Four misconceptions about mismatched thinking blocks on the Claude API**

Preserved thinking applies to Claude Fable 5.2, Claude Mythos 5.2, Claude Fable 5.1, Claude Mythos 5.1, Opus 5.5+, Sonnet 5.5+ and Claude Haiku 5.5. On these models a `thinking` block carries a `signature` recording the conversation that produced it, and the API compares that record with the conversation sent back.

**"Every integration has to migrate."** The deciding question is whether the harness, meaning the code that builds requests, modifies earlier turns, the system prompt or the tool list by any direct or indirect route. One that leaves all three alone has no migration to perform.

**"The API quietly ignores a block that doesn't match."** When the check is enforced, the default response to a mismatched block is a 400 error. Discarding the block is a behavior the developer must choose, using `drop_block`.

**"Turning on `drop_block` completes the migration."** The harness still makes the same edit afterward. What changes is the symptom: an error that anyone can see becomes reasoning that disappears without one. The migration guide for Claude Fable 5.2 treats `drop_block` as a stopgap.

**"Dropped blocks aren't billed, so dropping saves money."** The first half is true. The conclusion leaves out that a model such as Claude Fable 5.2 rebuilds the reasoning it has lost access to, which can increase output tokens.

For a developer looking at a 400 of this kind, the useful next step is to find which of the three compared parts changed between two consecutive requests, and to remove that edit or replace it with an append-only form where one exists.